`product` is a dimension of the Claude API's beta Get Artifact Activity endpoint (`GET /v1/organizations/analytics/artifacts`), usable in both `filter[]` and `group_by[]`. Its values are `chat_cowork_unified`, `chat`, `claude_code` and `cowork`, the surfaces that create artifacts. One value has a condition: `chat_cowork_unified` is accepted in a `product` filter only where Chat and Cowork unified is available.

```bash
curl -G https://api.anthropic.com/v1/organizations/analytics/artifacts \
    -H "Authorization: Bearer $ANTHROPIC_API_KEY" \
    -d 'date=2026-09-01' \
    -d 'filter[]=product:claude_code'
```